**What an eval input review covers**

An input review is the reading of an eval's proposed test cases by the owner of the Claude-powered app. The owner gets the real cases, never a summary, and weighs three things: whether they represent what the app really sees, which obvious cases are absent, and which included cases don't matter. One more item applies when the inputs were sourced from production data. In that situation the review also establishes that the owner is comfortable with this exact set living in the repo.